`UIStateTemplate<StateType>` is the TypeScript type of the `config` constant that each UI state file exports in the example use cases of the UI State and Components Specification, a design spec for the email agent demo in anthropics/claude-agent-sdk-demos. A template has four fields: `id`, `name`, `description` and `initialState`. The generic parameter names the type of the state. The package tracker example looks like this:

```typescript
export const config: UIStateTemplate<PackageTrackerState> = {
  id: "package_tracker",
  name: "Package Tracker",
  description: "Tracks package deliveries",
  initialState: { packages: [] }
};
```